A sales representative boards long flights most weeks. He shuts his laptop at the gate and often switches off his phone, and he wonders whether a task he hands to an AI agent would simply halt once his devices go dark.

With Claude Duet, his devices don't need to stay on. The app, announced by Anthropic as a research preview on October 21, 2026, has Claude acting as a proactive agent, and it has a virtual machine with its own browser. Because of that virtual machine, the changelog says, "your laptop or phone doesn't have to be on." This fits another behavior Anthropic lists for Claude Duet: Claude keeps going after the user steps away. To try it, the representative needs a Pro, Max, or Ultra plan and access through the waitlist, which starts in the US.